**Reminder cap in the quiet-agent pattern: the prompt injection risk**

The reminder cap is the point at which an application on the Claude API stops asking a silent agent for progress updates. In the beta quiet-agent pattern, those requests are turn-scoped system messages placed after tool results, and the cap should be two or three while the turn remains quiet. The reason is model behavior: Claude Sonnet 5.5 can take text that frequently follows tool results for a prompt injection. Anthropic's Python example sets the cap with `MAX_REMINDERS = 3`.